**`--config <path>` in the MCP Inspector**

`--config <path>` starts a read-only Model Context Protocol (MCP) Inspector session against a config file. The Inspector serves the file as-is: it never writes to it, seeds it, or migrates it, and the web UI does not allow editing it. There is no default path, so the flag has to be passed explicitly. Pointing it at a file that doesn't exist produces an error.

```bash
mcp-inspector --config ./mcp.json
```